At any given usage tier, an organization calling the Claude API got identical rate limits for three model families after Anthropic's announcement of June 26, 2026. The limits for Claude Opus were the reference point, and the two families brought level with it were Claude Sonnet and Claude Haiku. This parity held at every tier, from Start through Build to Scale.